# Write permissions for Outlook and Teams in the Microsoft 365 connector

The Microsoft 365 connector in Claude for Government lets Claude Desktop work with a member's Microsoft content through Microsoft Graph delegated permissions. An administrator chooses those permissions under **Access** on the **Microsoft 365** card of the Config page. Until at least one write permission is selected there, the connector is read-only. A write permission lets Claude act on the member's behalf, for example by sending mail, creating a calendar event or replacing a file. Three actions need more than a permission: creating sharing links, publishing pages and editing SharePoint lists also require the matching choice under **Optional tools**. Every selected permission must also be added and approved on the Entra app registration.

## Mail and calendar

Outlook work is split across four permissions.

- `Mail.Send` covers outgoing mail: sending, sending drafts and forwarding. Forwarding and sending drafts also use a mail read permission for pre-send checks, and any of `Mail.Read`, `Mail.Read.Shared` or `Mail.ReadWrite` serves.
- `Mail.ReadWrite` covers the contents of the mailbox. Claude can create, edit and delete drafts, trash, restore and delete messages, mark them read or unread, and apply or remove categories on them.
- `MailboxSettings.ReadWrite` covers mailbox behavior: creating and deleting mail rules, managing categories and configuring automatic replies.
- `Calendars.ReadWrite` covers events, which Claude can create, update, delete and respond to.

## Teams

Teams has three write permissions, one for each destination. `ChatMessage.Send` sends messages in chats that the member already has, `Chat.Create` starts new chats, and `ChannelMessage.Send` posts to channels.